A nightly report generator tried to wipe a directory, and the server refused the command. The developer now wonders about two things: whether the job has died, and whether he can add a "run it anyway" button to his admin panel.

His agent runs on Claude Managed Agents (beta) with the `auto` permission policy, under which the server evaluates each tool call first. When the server judges a call high-risk, it denies it and hands the agent an error tool result. That result has `is_error` set to `true` (`isError` in Java and PHP, `IsError` in C# and Go) and this content:

```
Permission to use {tool_name} has been denied.
```

The job hasn't died, because the session keeps running after the denial. The button won't work, though, since a client cannot override this denial. If he wants to decide on such calls himself, he can configure `always_ask` on the tool, which makes each call wait for his approval.